Sellers on a handmade ceramics marketplace keep their own spreadsheets for stock alerts, rewrite product descriptions late at night, and guess at discounts. The platform's developer wants to give them a daily helper.

The merchant agent in Claude for commerce, an open-source blueprint for commerce agents on Claude, covers this routine work in four ways. It presents a daily digest of what needs attention, including low stock, slow movers, and order exceptions. It improves listing content and fixes catalog data from material that the operator supplies. It recommends price changes and promotions within the store's guardrails and shows a margin preview. It drafts marketing campaigns with audiences, placements, and budget.

A seller with slow-moving mugs could spot them in the digest and then review a promotion with its margin preview. Any proposed write is staged for a person to approve. The reference code to fork is at https://github.com/anthropics/commerce-agents.